**Isn't Blaze SQL just a way for Claude to run SQL queries? I'd still need something else for charts and reports.**

Its Claude marketplace listing says it goes further than running queries. The listing calls BlazeSQL "a comprehensive Business Intelligence layer" and says that it also enables visualization, dashboards, advanced statistical analysis, predictive analytics and scheduled reports. For custom reports, it names two formats: PDF and interactive HTML. The plugin's tool list includes names related to charts and dashboards, such as `graph_sql_result`, `list_dashboards` and `read_dashboard`, next to `execute_sql`. By the listing's account, then, charting and reporting are part of what Blaze SQL offers along with querying.